A regional newspaper group keeps a text file of websites in version control: one list it approves and one list it wants shut out. Today a person reads the file and adjusts the group's Claude Tag Bundle to agree with it, and the two drift apart. The developer would like a merge to the file to apply the change.

Since December 22, 2026, the Claude Tag API has been able to manage a Claude Tag Bundle's allowed or blocked domains, so the merge job can make the update itself. Three conditions apply. The endpoints were released in beta for Claude Enterprise organizations. Requests have to carry the `experimental-claude-tag-2026-10-21` beta header. For authentication, existing Enterprise Admin API keys with the `write:claude_tag` scope are able to make the domain changes, so a key the group already holds works if it has that scope.